**I've been assuming that once a Claude request has a schema, I'm limited to plain one-at-a-time calls. Is that right?**

No, that assumption is too narrow. Claude structured outputs, which make responses follow a schema, are compatible with three features that change how you send or receive requests:

* **Batch processing** handles structured outputs at scale and comes with a 50 percent discount.
* **Streaming** delivers the structured output in pieces rather than as one finished response.
* **Token counting** counts tokens without compiling the schema.

The incompatibilities lie elsewhere. JSON outputs (`output_config.format`) don't work with citations, where the Claude API returns a 400 error, and they don't work with message prefilling.